**Why does my Safety Cases poller see the same case more than once?**

*I filter with `updated_at[gte]` and append each result to a table. Now I have duplicate rows, and a few are older than my timestamp. Bug?*

That's expected behavior in Anthropic's Safety Cases API, which is in beta as part of the Compliance API. Results include Safety Cases slightly older than the time you send, so consecutive runs can overlap. A Safety Case also comes back when it closes or when it gets a Safety Notice, a message from Anthropic about it. Key your storage on the case's `id`, for example `rvc_01Hq3Zt8KpWv5NcR2yLbXs7D`: add a row for an unfamiliar `id`, and update your existing copy when the `id` is already there.